A process planner sends one long script to build several features, waits a minute, and gets a timeout. She is unsure whether the work went through quietly or never happened.

The CAD adapter reference of the Claude for Manufacturing plugin answers this for the Fusion connector: a 60-second device timeout means the call was not delivered, not that it ran silently. To stay clear of it, the reference advises keeping each call under about 25 seconds and splitting long work across several calls. Toolpath generation, which the plugin's `quote-build` skill starts on its CAM path, is polled across calls rather than waited on inside one. For the planner, that means breaking her script into smaller pieces, sending each as its own call, and checking on any toolpath generation with later calls.